What a user watches during a streamed Claude API tool call and what the program executes come from different places. Execution relies on the assembled message: Python code calls `stream.get_final_message()`, finds the `tool_use` blocks and validates each `block.input`. Display relies on events emitted by `client.messages.stream(...)` while the turn is in progress:

```python
if event.type == "input_json":
    print(event.partial_json, end="", flush=True)  # tool input fragment
elif event.type == "text":
    print(event.text, end="", flush=True)          # prose
```

Prose shows up in `"text"` events, and fragments of the tool's arguments, good for live output, show up in `"input_json"` events.